`rendering/docx.md` is the fallback named in `rendering/claude-artifact.md`, both files of the `k12-lesson-plan-creation` skill in Anthropic's GitHub repository anthropics/k12-teacher-skills. It comes into use if Claude can't create the Design canvas, which holds a lesson's editable US-Letter pages, or can't write to it. In either case Claude is told to make every document a Word file with `rendering/docx.md` and not to mention a canvas.